**Q: I've heard there's a Code with Claude talk for people who are past the beginner stage with Claude Code. What's it called, and can I still see it if I wasn't there?**

The session you mean is "Beyond the basics with Claude Code", one of the Code with Claude sessions from London. Its subject is described as "the mechanics that separate basic Claude Code use from real leverage", which matches what you heard about it going past the beginner stage. You can still see it, because a recording is available to watch. The session's page on claude.com has a "Watch recording" option, at https://claude.com/code-with-claude/session/ldn-beyond-the-basics-with-claude-code, where the "ldn" prefix marks it as a London session.